The iOS Simulator pane in Claude Code Desktop opens on its own. No command and no setting is needed to bring it up. Whenever Claude builds, installs, launches, or checks your app in a simulator, the pane appears automatically next to the conversation and streams the simulated device's screen live. The feature is in public beta in Claude Code Desktop on macOS.